**`system`, `tools` and model changes once a block exists**

`system`, `tools` and the model can all differ on a request sent after Claude API compaction (beta, `compact-2026-09-04`), provided the model supports on-demand compaction. The block is still accepted, but thinking in kept turns, those following the block, may be invalidated on preserved-thinking models like `claude-sonnet-5-5`. Two safer routes exist. To replace `system` or `tools`, first compact the entire conversation so that no turns are kept, then make the change on the next request. To add an instruction or alter the available tools while leaving both parameters alone, append the change to `messages`.